The JetBrains plugin for Claude Code and the Agent SDK each lack a plugin browser of their own. The JetBrains plugin runs Claude Code inside the IDE's terminal, so you install Claude Code plugins there with the same steps as in any terminal session, such as `/plugin install` followed by the plugin's name. The Agent SDK takes another route: you load plugins through the SDK's plugin option.